**`artifactsConnectorsEnabled` and sending designs**

`artifactsConnectorsEnabled` is an administrator key for Claude Desktop on third-party (3P) that requires version 19.9903.0 or later. Setting it to `false` stops live artifacts, the interactive pages that Claude saves on the device, from calling users' connectors. In version 20.10192.0 or later, the same value also stops users from sending a design to another app such as Canva.

```json
{
  "artifactsConnectorsEnabled": false
}
```

Sending designs is also unavailable when the organization is HIPAA-ready, a case that applies to organizations on the Enterprise Admin Console.